Old turns look like safe places to save space in a birdwatching identification agent on Claude Opus 5.5. Its developer shortens earlier database lookups to one line, rounds coordinates in past tool calls, and swaps older photos for thumbnails. Afterwards the agent's earlier reasoning stops carrying forward.

Each step is an edit under preserved thinking, the Claude API check that a replayed `thinking` block still matches the conversation that produced it. In already-sent turns, these all count:

- changed `tool_use.input` values (the rounded coordinates)
- changed tool-result text (the shortened lookups)
- changed image bytes (the thumbnails)

Any other difference outside the ignored cases, such as key order or `cache_control` markers, counts too. The result is reasoning lost after the edit point (`drop_block`) or a failed request (`error`). He should resend those turns unchanged. The API's own context editing and threshold compaction never count as edits.